**How do I turn on high-res images for Claude Opus 4.7? Can't find the flag.**

There isn't one to set. High-resolution image input arrived with Claude Opus 4.7 on April 16, 2026, and it was automatic, with no beta header required.

It raised the maximum image resolution from 1,568 to 2,576 pixels on the long edge, for improved performance on computer use, screenshot understanding, and document analysis. The warning concerns token use: images on Claude Opus 4.7 might use up to approximately 3x more image tokens than on prior models. Account for that in any estimate based on an earlier model's image usage.